A physical therapist with no programming degree had an idea for a tool to organize exercise plans. He doubted he could make real software without hiring engineers, and he wanted to see proof that others had done it.

The Builder stage at Code with Claude: Extended San Francisco, held by Anthropic on May 7, 2026, addressed people with that doubt. Anthropic's premise for the stage was that shipping real software no longer requires a CS (computer science) degree or an engineering team. What it does require, in Anthropic's view, is a problem you understand and the will to solve it. The stage was billed as showing working demos, real code and the techniques behind each, so an attendee like the therapist could see finished projects together with how they were made.